**Rolling back while another build is being scanned**

Picture a Claude Enterprise plugin whose newest version is waiting for its content scan when an on-call engineer rolls members back to an older one. The newer version survives in storage, but it will not be served afterward unless somebody selects it. The rollback cancelled the wait. Cancelling any wait is a side effect of every successful served-version change in the Plugins API, the request `POST /v1/organizations/plugins/{plugin_id}`.